Nine columns make up the status table used when hill-climbing a Claude-powered app with `/claude-api hillclimb`:

```
| round | change (one line) | test | train | s/turn | out toks | tool calls | $/run | spend |
```

Each round gets a single row, and round 0 is the baseline. The change is described in one line, followed by the test and train scores, then the latency, output token, tool call and cost figures. Beneath the rows comes a line that names the best round so far and the next change to try.